Subscribers on Claude Max, Claude Ultra, premium Team seats, or premium seat-based Enterprise seats do not receive 50% more weekly usage for Fable. They have one weekly limit that every model draws from, and their included use cannot exceed it. Up to half of that limit may be spent on Claude Fable 5.2, Fable 5.1, or Fable 5, which is what the 50% Fable allowance means. To see how much has gone to Fable and how much to other models, they can check their usage settings.